**Can the next call be decided without the model?**

That question separates two kinds of tool workflows on the Claude API. Fetching 20 records or probing 50 endpoints spreads one operation over many items, and a script can carry it out on its own. A chain in which Claude has to read and reason about each answer before choosing the following call is different: the trip back to the model is unavoidable. The first kind is a strong fit and the second a weak fit for programmatic tool calling, the feature that runs tool calls from Claude's code in a code execution container (tool version `code_execution_20260120` or later).